On Thursday morning, Yusuf, editor of a regional recipe site, opens his reports and sees visits far below normal. He cannot tell whether readers have left or whether last week's site update broke the counting.

That question is the first one addressed by `ga4-traffic-drop-diagnosis`, a skill in Google Analytics Skills by PaidSync.ai, a plugin in the Claude marketplace. The skill finds why sessions, users or key events dropped in Google Analytics 4 (GA4). According to its listing, it works out whether the fall is a real drop or broken tracking, and it identifies the exact day the fall started. It also finds which channels, devices, countries and landing pages carry the drop, and it looks at consent and tag changes.

Yusuf can compare that start day with the date of his update. The skill works from GA4 exports or live through the bundled PaidSync connector.